An alert at a laundromat chain fires whenever a request to the model service lacks a session tag. It goes off once a minute, including right after the machine-monitoring agent's server boots and before any job has begun.

The untagged requests are credential checks. When the Claude API is its inference provider (the service that answers model calls), a self-hosted Claude Managed Agents server asks the Claude API whether its credential for model calls is valid. It does so at startup and then every 60 seconds. The checks run no inference, and they carry none of the three ID headers: `anthropic-managed-agents-session-id`, `anthropic-managed-agents-agent-id`, and `anthropic-managed-agents-environment-id`.

The alert should therefore apply to model calls only. If once a minute is the wrong rhythm, change `health.check_interval` to set a different interval.